# Worked example: trying Claude Desktop on one laptop through Google Cloud

Priya's company buys Claude as Claude Models on Google Cloud (Google managed), which runs on Agent Platform, formerly Vertex AI. She already uses Claude Code through the company's project and wants to try Claude Cowork. Cowork sessions run in Claude Desktop, and Claude Desktop can use Claude models through that same project.

An IT administrator usually deploys Claude Desktop to every device, so she asks first whether hers has done so. The rollout hasn't happened yet, and she fills in the values by hand on her own machine.

**Opening the settings.** She goes to **Developer → Configure Third-Party Inference…**, which opens the in-app configuration window.

**Choosing the provider.** In the Connection section she sets **Inference provider** to **Vertex AI**.

**Completing the Vertex AI credentials card.** Her project ID goes into **GCP project ID**. For **GCP region** she enters `global`, which the field accepts. The card then needs exactly one credential source. Earlier she had run this command for Claude Code:

```bash
gcloud auth application-default login
```

The command produces a file of Application Default Credentials, and **GCP credentials file path** accepts that file. She points the field at it and adds no second source.

**Adding a model.** The credentials alone don't finish the configuration. Under Models, she adds a **Model list** entry, since at least one is needed. The value is the publisher model ID of a model that her project has enabled in Model Garden, the part of the Google Cloud console with a card for each model.